**User types and error scenarios in the Zoom plugin's pre-launch checklist**

The pre-launch checklist in the Zoom plugin's testing guide, titled "Before Going Live", gives specific cases for two of its items. For testing with multiple user types, it names host, participant and admin. For testing error scenarios, it names invalid tokens and network failures. The Zoom plugin is a partner-built Claude plugin for planning, building and debugging Zoom integrations, and it is published in Anthropic's knowledge-work-plugins GitHub repository.